**Our team runs Managed Agents workers in Python, TypeScript and Go. Is there one shared stop method, or does each SDK do it differently?**

Each SDK cancels the self-hosted Claude Managed Agents worker, `EnvironmentWorker`, through its own mechanism. Python code cancels the task running `run()` or `handle_item()`, TypeScript code aborts the `signal`, and Go code cancels the context. The worker installs no signal handlers, so connect SIGTERM and SIGINT yourself:

```python
task = asyncio.create_task(EnvironmentWorker(client, workdir="/workspace").handle_item())
loop = asyncio.get_running_loop()
for signum in (signal.SIGINT, signal.SIGTERM):
    loop.add_signal_handler(signum, task.cancel)
```

In TypeScript, pass `signal: controller.signal` to the constructor and call `controller.abort()` from `process.once` handlers. In Go, use `signal.NotifyContext(ctx, os.Interrupt, syscall.SIGTERM)`. Put this in every per-session container entrypoint, so that a stopped container still uploads its memory changes.